**Bringing a saved value into a mod's reactive state**

To show a value saved in an earlier session, a Claude Code mod copies it from `$.store`, its persistent key-value store, into `$.state`, which drives the drawing. The copy is needed at two moments: in the `session.start` hook, and in the `classic.SessionStart` hook that follows the resets done by `/clear`, `/resume`, and `/branch`. Putting the copy in one function lets each hook run `await loadCount($)` before `return next(e)`. In JavaScript, that function is `loadCount`:

```javascript
import { atom, update } from 'claude-code'

const count = atom({ plugin: 'hello-tabs', key: 'count' }, 0)

async function loadCount($) {
  const saved = Number((await $.store.get('count')) ?? 0)
  await update($, count, () => saved)
}
```